**How much history is lost when thinking is removed?**

The loss begins at the earliest removed block: all messages following it leave the Claude API prompt cache. If the first assistant turn of a long chat contained thinking, nearly the whole conversation is affected. The trigger is a plain user message, as opposed to a tool result, sent while thinking is enabled. It happens on Sonnet models older than Claude Sonnet 4.6, Opus models older than Claude Opus 4.5, and Haiku models up to and including Claude Haiku 4.5, all of which strip previously cached thinking blocks.